A hotel group's platform lead assumes that connecting a Google Cloud project and an Azure subscription to Anthropic exposes the same things, so her notes have a single line for both: "read-only." The two grants deserve separate lines.

Linking in Anthropic's Verification Portal requires verification access, which a cloud admin grants by running the setup the portal shows. What Anthropic receives depends on the cloud:

- **Google Cloud:** read-only access to the project's basic details and its IAM policy.
- **Microsoft Azure:** the Reader role on the subscription. That role can view the subscription's resources and settings, and also some data such as logs.

The Azure line should mention the logs, because Reader is not limited to settings. A project owner runs the Google Cloud setup, while Azure needs a directory admin and a subscription owner.